**We already run OpenTelemetry in production. Do we have to add a console exporter to trace Claude?**

*A teammate says it's a mandatory part of the Anthropic SDK setup.*

Your teammate is describing a step that doesn't apply to you. The first step for everyone is to install the Anthropic SDK or upgrade it to the latest version. In Python, for example:

```bash
pip install --upgrade anthropic
```

Installing the OpenTelemetry SDK with a console exporter is an additional step for applications that don't use the OpenTelemetry SDK yet. The console exporter prints spans, which lets a newcomer see them before connecting an observability platform. Since your application already uses the OpenTelemetry SDK, the Anthropic SDK upgrade is the install work that you need, and your own exporter sends the spans onward.